Among its hours anomalies, the payroll-prep skill in Anthropic's Small Business plugin flags three patterns and notes the likely meaning of each. Zero hours for someone who normally works is often a missing timesheet and sometimes a quiet termination. More than 16 hours in a day is almost always a punch error, though occasionally real. Seven consecutive days worked matters for fatigue and, in some states, for premium pay. Each is raised with the owner and left uncorrected.